**Q: I just installed Claude Code. How much configuration should I do before my first task?**

Usually none. Claude Code is built so that, in most cases, a first plain prompt in a fresh session already does the right thing. Start there.

Setup pays off when your project has knowledge, rules or constraints that Claude can't see from the code alone. Typical examples are a deploy process that lives in someone's head, a file that must never be read, a check that has to pass before anything counts as done, or a budget you need to stay under. No default can know those things about your project, so a small amount of setup on your side is worthwhile for them.